# Worked example: checking a list of Claude model IDs for Amazon Bedrock

A developer has drafted six inference profile IDs for the `bedrock-runtime` endpoint. Each ID is a routing prefix, a period and a base model ID. The task is to check them against Anthropic's model table.

| Draft ID | Verdict |
| :--- | :--- |
| `eu.anthropic.claude-fable-5-2` | Listed |
| `eu.anthropic.claude-fable-5-1` | Not listed |
| `eu.anthropic.claude-mythos-5-2` | Listed, with limited availability |
| `eu.anthropic.claude-opus-4-5-20251101-v1:0` | Listed, deprecated model |
| `eu.anthropic.claude-opus-5-6` | Not listed |
| `global.anthropic.claude-opus-4-1-20250805-v1:0` | Not listed |

**Why three pass.** Claude Fable 5.2, Claude Mythos 5.2 and Claude Opus 4.5 each take `global`, `us` and `eu`.

**Why three fail.** Claude Fable 5.1 and Claude Opus 5.6 are limited to `global` and `us`. That limit also applies to Claude Sonnet 5.6 (`anthropic.claude-sonnet-5-6`), Claude Mythos 5.1 (`anthropic.claude-mythos-5-1`) and Claude Fable 5 (`anthropic.claude-fable-5`). The deprecated Claude Opus 4.1 is narrower still and takes only `us`.

**Corrected IDs.**

```text
us.anthropic.claude-fable-5-1
global.anthropic.claude-opus-5-6
us.anthropic.claude-opus-4-1-20250805-v1:0
```

**Conditions beyond the ID.** A valid prefix does not open Claude Mythos 5.2 or Claude Mythos 5.1 to everyone. Only organizations verified through one of Anthropic's verification programs, for instance the Cyber Verification Program, can use them.

The mix of Claude Fable and Claude Opus 5.6 has a retention consequence. If the account enabled Bedrock data retention for Claude Fable, Claude Opus 5.6 prompts and responses are kept too, because the setting spans the AWS account in each region where it was set. A project may have a separate setting.